**Q: Which path bugs got fixed in the browser-use-demo's `tools/browser.py`?**

Two were corrected on 10/6/25 in `browser_use_demo/tools/browser.py`, part of the anthropics/claude-quickstarts repository. The first concerned the `browser_tool_utils` directory, which holds the JavaScript utility files:

```python
# before
Path(__file__).parent / "browser_tool_utils"
# after
Path(__file__).parent.parent / "browser_tool_utils"
```

The second was the import path for `browser_key_map`, changed so that KEY_MAP is imported correctly:

```
before: .browser_tool_utils.browser_key_map
after:  ..browser_tool_utils.browser_key_map
```

Both fixes point one level higher than the old versions did. The utilities sit at `browser_use_demo/browser_tool_utils/`, while `browser.py` sits one folder down in `browser_use_demo/tools/`, so the earlier paths pointed to the wrong place.